Sending messages, publishing and changing access are three things that no tool in the Woodstitch plugin does, according to its Claude marketplace listing. Some of the tools do act on the user's account: they create and price a study, spend account credit up to an approved quote, stop a study or delete an uploaded file. In that order, these Woodstitch tools for text-to-speech listening studies are `create_eval`, `start_eval`, `cancel_eval` and `delete_file`.